Sofia, a data analyst, received a small desk pet from a coworker who had already flashed it. It sits next to her Mac, and she can't tell how to make the Claude app notice it.

The device runs Anthropic's claude-desktop-buddy firmware, and pairing happens in the Claude desktop app:

1. Enable developer mode with **Help → Troubleshooting → Enable Developer Mode**. The app's Bluetooth Low Energy API is available only in this mode.
2. Open the Hardware Buddy window with **Developer → Open Hardware Buddy…**.
3. Click **Connect** and pick the device from the list.
4. Grant Bluetooth permission when macOS prompts for it on first connect.

Sofia won't need to repeat this each morning. Once paired, the bridge between the app and the device auto-reconnects whenever both sides are awake.